**Q: What do the per-screen results from ip-legal invention-intake look like?**

In the `/ip-legal:invention-intake` skill from Anthropic's claude-for-legal repository, Claude is told to walk through the screens in order, beginning with novelty signals and then obviousness flags, and to give each screen its own verdict. There are three possible verdicts:

```
✓ clear
🟡 flagged — needs further look
🔴 red flag
```

Every verdict comes with an explanation, and the skill asks for that reasoning to be brief and not padded. These results belong to a first-pass screen by a non-specialist, which the skill states is not a patentability opinion.